**Voice-insights use cases do not add Scribe endpoints**

Searchable archives, ticket enrichment, post-call summaries, compliance logging, customer-support QA pipelines and analytics driven by sentiment or keywords are all legitimate ways to design a system around transcription. Some of Zoom's blog material on AI Services and Scribe presents Scribe in exactly these voice-insights settings. None of that framing, however, enlarges the set of Scribe endpoints that Zoom currently documents. That distinction is drawn by the Scribe skill, which belongs to the partner-built Zoom plugin for Claude in the anthropics/knowledge-work-plugins repository.